`client.beta.memoryStores` is how the TypeScript SDK exposes memory stores for Claude Managed Agents on Amazon Bedrock (beta). The same resource carries a different spelling in each of these SDKs:

| SDK | Memory stores resource |
| --- | --- |
| Python | `client.beta.memory_stores` |
| C# | `client.Beta.MemoryStores` |
| Go | `client.Beta.Bedrock.MemoryStores` |
| Java | `client.beta().bedrock().memoryStores()` |
| PHP | `$client->beta->memoryStores` |

Use these names on Amazon Bedrock even if another Claude Managed Agents guide shows something else.